Calling a Zoom SDK from a language other than C++, or combining it with a GUI framework, requires either a wrapper or direct integration. The reason is the implementation language, since Zoom's native SDKs are C++ code. This is the starting premise of the Zoom plugin's guide "SDK Wrappers and GUI Integration", published in Anthropic's knowledge-work-plugins repository on GitHub.